Traditional tool calling with the Claude API is a loop run by the application. It calls `messages.create` with the query and the tool definitions. When the model stops with the `tool_use` stop reason, the application executes the requested tool, adds the output to the messages and calls the model again. The Claude Cookbook tutorial on Programmatic Tool Calling (November 24, 2025) uses this as its Python baseline on `claude-sonnet-4-6`, through the beta endpoint:

```python
response = client.beta.messages.create(
    model=MODEL,
    max_tokens=4000,
    tools=tools,
    messages=messages,
    betas=["advanced-tool-use-2025-11-20"],
)
```